Confidentiality, conflicts and fees are the topics on which the California Rules of Professional Conduct part from the ABA Model Rules. The gap matters for bar study because the MPRE draws on the ABA Model Rules while California examines candidates on its own rules. This professional responsibility split is one of the common divergence areas set out in `bar-prep-questions`, a skill in the Law Student plugin of Anthropic's claude-for-legal repository.